Mei, a platform engineer, is tired of Claude Code pausing to ask which of two reasonable approaches she prefers. She wants it to push ahead, but on her deployment repository she also wants to keep approving actions herself.

Two separate features are involved. Auto mode, the permission mode where a classifier model reviews actions in place of routine prompts, also nudges Claude to continue without stopping for clarifying questions. Claude does still ask when her prompt or a skill explicitly relies on a question. Auto mode would reduce the pauses, but it would remove the routine approvals she wants too.

The better fit for Mei is the Proactive output style. Setting it gives stronger autonomous behavior while the session stays in a permission mode that still prompts her, such as Manual mode. She can reserve auto mode for tasks whose general direction she trusts.